Suppose Luminance or Kira processes 500 documents and flags 80 with change-of-control clauses. A human reads each of those 80, and the time saved is the reading of the other 420, the clean ones. These illustrative numbers show how a tool can narrow a document set while a person still reviews everything flagged. They describe the trust level called "Full human review of flagged" in `ai-tool-handoff`, a skill from the corporate-legal plugin in Anthropic's `claude-for-legal` GitHub repository.